A blank Conclusion, an Application made of STUDENT ANALYSIS prompts and a Rule flagged RESEARCH NEEDED make up the IRAC (Issue, Rule, Application, Conclusion) block that a clinic student receives for every issue in a case. Before those blocks, the issues are put in question form. Following them come the strengths, the weaknesses, the open questions and a summary of research gaps. This sequence defines the `memo` skill of Claude for Law School Clinics, the legal-clinic plugin in Anthropic's anthropics/claude-for-legal repository.